**`CLAUDE_CODE_USE_POWERSHELL_TOOL`**

`CLAUDE_CODE_USE_POWERSHELL_TOOL` controlled the PowerShell tool as described in the Claude Code 2.1.111 release of April 16, 2026. On Windows, where the tool was progressively rolling out, the variable let a user opt in or opt out. On Linux and macOS, setting it to `1` enabled the tool, on the condition that `pwsh` was on PATH.

```bash
CLAUDE_CODE_USE_POWERSHELL_TOOL=1 claude
```